# Questions a healthcare compliance lead asks about Claude Tag

Claude Tag is the Claude app that works in Slack channels. These answers are not legal advice.

**May we connect our electronic health record system?**
No. Anthropic's Business Associate Agreement doesn't cover Claude Tag, so connect only tools that never hold protected health information (PHI), for example a code host, an issue tracker, or internal documentation. Clinical systems and patient communication tools stay unconnected too. Email and calendar count as PHI-bearing until your compliance team confirms otherwise.

**Can we disable members' personal connectors in channels?**
Not entirely; no organization setting does that. After a member allows it, Claude can use that member's own claude.ai connectors in a channel for that member's requests.

**How do we stop one particular connector?**
Restrict it for the organization on the **Connectors** admin page at `claude.ai/admin-settings/connectors`. The restriction holds when Claude uses a member's connectors in a channel. Treat the connectors you leave unrestricted as tools that must stay PHI-free.

**Once the settings are correct, are we finished?**
No. Settings keep Claude out of unapproved channels and tools, but they can't prevent someone from typing PHI where Claude reads. Staff need training that patient information never belongs in a public channel, in a channel Claude has been added to, or in a tool Claude is connected to. Point your data loss prevention tooling at the approved channels as well.

**Are our conversations used for training, and how long are they kept?**
By default, Slack conversations with Claude aren't used to train Anthropic's models. Claude Tag data is kept until an admin action deletes it, and your organization may separately have a retention period set for sessions.